An employment lawyer reading an assessment of a hiring tool comes across an effective date and a mention of EEOC guidance. She wants to know whether they were confirmed or only recalled.

In the aia-generation skill of Anthropic's ai-governance-legal plugin, citations that come from model knowledge and are real but should be checked carry the `[verify]` tag. The skill assigns that tier to specific delegated or implementing acts, regulator guidance, NYC DCWP rules, Colorado AI Act provisions, harmonized standards, effective dates, EEOC guidance, and anything post-2023.

Her two items, if they came from model knowledge, would therefore show `[verify]`, a signal to check them before relying on them. As a lawyer-role user she gets the tag inline, since the skill assumes lawyers know what it means.